**Decision guide: does the SAP Fiori MCP Server plugin fit the task?**

Three questions help a developer decide whether the SAP Fiori MCP Server, a plugin offered through the Claude plugin marketplace, matches the work in hand.

1. **Does the work concern an SAP Fiori application?** The tools that this plugin supplies are SAP Fiori development tools. Its marketplace description names no other application type, so a project of a different kind falls outside what the description covers.

2. **Is Claude Code the working environment?** The plugin is described as an MCP server for Claude Code. An MCP (Model Context Protocol) server exposes tools that an AI application can use, and Claude Code is the only such application that the description names.

3. **Is the goal to create an application or to change one?** Either answer fits. The listing's stated purpose is to "Build and modify SAP Fiori applications with AI assistance," which covers a developer starting a new SAP Fiori application as well as one altering an application that already exists.

A developer who works on SAP Fiori applications in Claude Code can find the plugin at claude.com/marketplace/plugins/sap-fiori-mcp-server. That page offers a "View source" link for the plugin and showed 652 installs when it was recorded.